Editing the system prompt, maintaining the shared end-to-end eval, and reviewing newly contributed skills, tools and evals all fall to the same owner under the ownership table in CONTRIBUTING-skills.md, a template in the anthropics/single-agent-loop-kit repository. That owner is the central agent team. For the system prompt the table is exclusive, reading "The central agent team. Nobody else edits it", so domain teams that contribute skills to the agent cannot change the prompt themselves.